`unsupportedApis` is a field on the object that the Zoom Apps SDK's `config()` returns. The Zoom plugin's troubleshooting guide says that if it contains an API the app needs, the Zoom client is old and the user has to update it. The field also helps when the Collaborate or Layers APIs are missing, which the guide attributes to host privileges or a client/version mismatch. In that case the developer checks `unsupportedApis` and `clientVersion`, ensures the required features are enabled in the Zoom Marketplace, and tests as meeting host where required.